**I've used plenty of code scanners. How does Anthropic say Claude Security actually looks at code?**

Anthropic compares Claude Security, its vulnerability scanning product, to a skilled security researcher reasoning through the code. By Anthropic's account, it scans code in parallel, takes context into account, and follows data as it flows from one file to another. The company says this lets it identify complex vulnerability patterns that involve several components at once, which traditional scanners might not detect. After Claude Security finds a vulnerability this way, it suggests a fix.